Sometimes the `no credential configured for provider "gateway"` error in Claude Desktop on third-party (3P) is fixed by an upgrade rather than a configuration edit. One option is moving Claude Desktop to a version that reads `inferenceGatewayAuthScheme: "sso"`. The other is upgrading the gateway to the current Claude Code version, followed by quitting and reopening the app. This applies to a Claude apps gateway, a bootstrap server that fills in connection keys itself, so you can't add `inferenceCredentialKind` there. Its earlier versions send `inferenceGatewayAuthScheme: "sso"` instead.